**How an external script sees directories added with `/add-dir`**

When a Claude Code user brings extra directories in through `/add-dir`, an external script may need to know which ones they are. Claude Code 2.1.47 (February 18, 2026) made that information available in the statusline JSON. A script finds it by looking inside the `workspace` section for `added_dirs`.